A backend developer at a logistics firm has written two helper roles for his Python agent, one that gathers information and one that checks it. He cannot see where to plug them in so that the main agent can use them.

In the Claude Agent SDK for Python, such helpers are sub-agents, and they go in the `agents` option of `ClaudeAgentOptions`. That option is a dict that maps each name to an `AgentDefinition`. `"Task"`, the tool the main agent calls to delegate, goes in `allowed_tools` alongside the research tools:

```python
agents={
    "researcher": AgentDefinition(
        description="Gathers raw information about a company...",
        prompt="You are a thorough research analyst...",
        tools=[...research tools...],
        model="haiku",
    ),
    "fact_checker": AgentDefinition(...),
},
allowed_tools=["Task", ...research tools...],
```

The bracketed placeholders stand for his own tool names. The dict keys are the names the main agent uses later, as in `Task(subagent_type="researcher", prompt="...")`.